**How can I check that the artifact text I saved is complete?**

Compare it with what Get artifact metadata reports. In the Claude Enterprise Compliance API, that endpoint computes `size_bytes` and `md5` over the UTF-8 encoding of one artifact version's text. The artifact content endpoint wraps the same text in a JSON object, so take the `content` value out first and leave the rest of the response body, such as `title` and `artifact_type`, out of the calculation.

In Python, with `artifact` as the parsed content response and `metadata` as the parsed metadata response for the same `version_id`:

```python
text_bytes = artifact["content"].encode("utf-8")
assert len(text_bytes) == metadata["size_bytes"]
```

Compute the MD5 digest over `text_bytes` as well. Count bytes after encoding, not characters.